**Where each part of an eval case goes**

When writing a test case for a Claude Code plugin, the text Claude is asked goes in the body of `prompt.md`, whose frontmatter takes case and run fields. A grader's rubric goes in the body of its own `graders/<name>.md` file, below frontmatter giving type and options. `context.*` fields, or an entire single-file case, belong in the optional `case.yaml`, and the fixtures, scripts, or transcripts it references sit alongside. Mocks meant for just this case use an optional `mocks/` folder. Together these form the case directory that `claude plugin eval` (v2.1.269 and later) reads.